**Expires in** sets the lifetime of both token types for a Claude Enterprise MCP tunnel in claude.ai. For a setup token, the lifetime is 1 day unless the Owner selects 7 days. For a connect token, the Owner selects a lifetime and records when it expires so that the date can be tracked. Either token is shown a single time, so the Owner copies it at creation. Handle the connect token with care, because any tunnel client that connects with it can receive any request for the tunnel.